**Q: Set `--bedrock-region` on `ant`, but requests aren't going to Amazon Bedrock. Why?**

Another credential or platform setting is probably winning. When Anthropic CLI 2.15.0 (2026-12-01) introduced `--bedrock-region` (`ANTHROPIC_BEDROCK_REGION`), it gave these precedence over the Bedrock region:

- `ANTHROPIC_API_KEY`
- an auth token
- a profile named with `--profile`
- federation
- Google Cloud, AWS and Foundry settings

An API key exported in your shell is therefore enough to override the region. To find out what the CLI is using, run this command, which shows which one is in use:

```sh
ant auth status
```